An ERP administrator knows that his plant tacks the drawing version onto the end of each part number. He asks whether the assistant will notice that habit by itself when it compares versions.

The `supplier-quote-request` skill in the Claude for Manufacturing plugin is written not to guess. It takes the location of the revision on the ERP item master from the `### ERP scope` section of the profile, which gives one of three answers: a named field, the item-ID suffix with its pattern, or not in the ERP. The location is never inferred. For this plant, the profile needs to name the item-ID suffix and its pattern. When there is no setting, the skill tells Claude to say that the ERP's revision location is not set and that the check could not use the ERP.